Before each merge, someone on Dele's team starts their Model Context Protocol (MCP) server by hand, looks at which tools it offers, and writes "looks fine" on the pull request. Dele maintains the build pipeline and wants a machine to perform that check.

The MCP Inspector, the reference tool for testing and debugging MCP servers, has a client for this. Its CLI client, selected with `--cli`, is scriptable and machine-readable, and it is intended for CI, shell pipelines and coding agents. Dele gives it the command that launches the server and the method to run:

```bash
npx @modelcontextprotocol/inspector --cli node path/to/server/index.js --method tools/list
```

The command lists the server's tools and exits, so it fits in a pipeline step with nobody watching. The build machine needs Node.js 22.23.4+, 24.22.1+ or 26.12.1+, and `npx` runs the Inspector without an install step.